The compatibility spreadsheet for a newsroom's research assistant has three separate tabs, one each for Claude Models on Google Cloud (Anthropic managed), Claude Models on Google Cloud (Google managed) and Microsoft Foundry (hosted on Anthropic). An engineer is filling in which models can condense a reporter's long session at the application's request.

The capability is on-demand compaction: a request with the `compaction` parameter and the `compact-2026-09-04` beta header yields a signed summary block in place of a reply. For this feature the three tabs can become one, because the three offerings share a single availability entry. The API is the Messages API, the status is Beta, and the same 17 models are listed on each.

Microsoft Foundry (hosted on Azure) is not part of that entry. It needs its own tab, with seven models.